`include_inherited = true` makes a Claude Tag Terraform data source return the settings that apply after inheritance instead of the ones stored on the channel or workspace. It works on the single-object data sources `anthropic_beta_claude_tag_slack_channel` and `anthropic_beta_claude_tag_slack_workspace`:

```hcl
include_inherited = true
```

Those two data sources also accept `find_one_by`, which looks up the `slch_` or `slws_` ID from Slack's own IDs. The Claude Tag API is in beta for Claude Enterprise organizations only.